A user of Claude Desktop on 3P can put a file into Google Drive by hand from the file's card, where the control is a button labeled **Google Drive**. One administrator setting rules this out. If the managed Drive server's per-tool permissions, kept under `toolPolicy` in its entry, mark the tool `create_file` as `blocked`, the user can't upload this way. The row in the server's entry looks like this:

```json
"toolPolicy": { "create_file": "blocked" }
```